**Annotated timeline of one turn in a Claude Managed Agents session (Python SDK)**

This timeline traces a single request through the session event stream, a beta feature. The stream is already open when step 1 begins.

**Step 1, application to agent.** The application passes one event in the `events` list of `client.beta.sessions.events.send`:

```python
{"type": "user.message", "content": [{"type": "text", "text": "Summarize the repo README"}]}
```

The `content` value is an array of blocks. This event belongs to the `user.*` family, which starts a session and steers it. The application may also send `system.message` events, which append system-level context.

**Step 2, session to application.** Events come back in three groups: session events, span events and agent events. They report session state and agent progress.

**Step 3, a pause in the output.** No response text prints while the model is generating. Each `agent.message` is buffered until the model request behind it completes. An interface that needs text earlier uses event delta previews.

**Step 4, text and exit.** The consumer handles what arrives:

```python
for event in stream:
    match event.type:
        case "agent.message":
            for block in event.content:
                if block.type == "text":
                    print(block.text, end="")
        case "session.status_idle":
            break
        case "session.error":
            error_message = event.error.message if event.error else "unknown"
            print(f"\n[Error: {error_message}]")
            break
```

Only text blocks are printed. The loop has two exits. On `session.status_idle`, the agent has stopped and is waiting for input. On `session.error`, the event through which a session reports errors, the handler prints the message, substitutes `"unknown"` when `event.error` is absent, and leaves the stream.